**Q: Does Anthropic treat GDPR as a privacy matter that is separate from security? I assumed those were two different tracks.**

Not in the way Anthropic describes it. When asked about its approach to GDPR and related issues, Anthropic says that it approaches data privacy and security holistically. The two are named together and handled as one concern. They are not presented as a privacy program on one side and a security program on the other.

For the specifics of how personal data is handled, Anthropic points to its Privacy Policy, its Data Processing Addendum, and its Help Center articles.